# Five mistaken beliefs about Claude API agents, corrected

**"I need to find the right thinking budget for my agent."** With adaptive thinking, which is requested as `thinking: {type: "adaptive"}`, no token budget exists to be tuned. Claude settles on a thinking depth for each request.

**"Effort only changes how long the final answer is."** The effort parameter, `output_config: {effort: ...}`, adjusts thoroughness against token efficiency, and it also affects tool use. At lower effort, expect fewer tool calls that are more consolidated, along with less preamble and terser confirmations.

**"The highest effort is the right setting for every job."** `max` is meant for work where correctness matters more than cost. For other work, `medium` is often a favorable balance.

**"A bash tool can do nearly everything, so it has no downside."** The first half is true: a bash tool, through which Claude issues shell commands, lets Claude perform almost any action. The price is paid by the harness, meaning the developer's code that handles Claude's tool calls. Bash offers it no action-specific hook, so it lacks a clear point at which to intercept, gate, render or audit one kind of action.

**"An approval step is equally easy to add however Claude sends an email."** Compare two ways in which that action can arrive:

```
send_email
bash -c "curl -X POST ..."
```

The first is a dedicated tool, and the harness can easily hold the call until the user confirms. The second is only a command string, which makes it hard to gate.